`cmek_preserve` activities share their field set with `anthropic_access` activities. Both come from Access Transparency on Claude Platform and appear on the Compliance API Activity Feed: the first records Anthropic preserving content beyond standard retention, and the second records an Anthropic employee viewing content. The event type is the only structural difference, so parsing code written for either one works for the other. Read `accessed_at` according to the type, since on a `cmek_preserve` activity that timestamp gives the moment the content was preserved.